**Giving the user everything when a search finds five results or fewer**

When a cross-tool search turns up only 1-5 results, summarizing is considered unnecessary. Claude is instructed to hand over all of it: a direct answer synthesized from what was found, then the detail of every result along with its context, and finally full attribution of where each piece came from. That is the small-result-set strategy of knowledge-synthesis, a skill in the enterprise-search plugin from Anthropic's knowledge-work-plugins GitHub repository.